Too many questions in one message can overwhelm a user who is describing a skill they want built. The recommended approach is to lead with the most important questions and follow up as needed. Useful topics are the functionality the skill should support, examples of how it would be used, and the words a user would say that should trigger it. An image-editor skill, for instance, might face requests like "Rotate this image." This questioning advice belongs to Step 1 of the creation process in skill-creator, part of the anthropics/financial-services GitHub repository.